**A session from join to leave: callbacks in the Zoom Video SDK for Windows**

The `video-sdk/windows` skill, part of the Zoom plugin in anthropics/knowledge-work-plugins, organizes video display around five SDK events. A C++ class such as `MainFrame`, derived from `IZoomVideoSDKDelegate`, overrides one callback per event and manages users' video canvases in response. It keeps its state in `std::map<IZoomVideoSDKUser*, IZoomVideoSDKCanvas*> subscribedUsers_` and displays video in an `HWND` named `videoWindow_`.

**1. The session is joined.** `onSessionJoin` starts the local user's video first and subscribes to self video second:

```cpp
IZoomVideoSDKVideoHelper* videoHelper = sdk->getVideoHelper();
videoHelper->startVideo();

IZoomVideoSDKUser* myself = sdk->getSessionInfo()->getMyself();
SubscribeToUser(myself);
```

`SubscribeToUser` is the class's own helper. It does nothing for a null user or one already present in `subscribedUsers_`, and it records a user only after the subscribe call reports `ZoomVideoSDKErrors_Success`.

**2. Others arrive.** `onUserJoin` subscribes to new remote users.

**3. Video turns on or off.** `onUserVideoStatusChanged` re-subscribes to the remote users it lists.

**4. Someone leaves.** For each departing user, `onUserLeave` unsubscribes with `canvas->unSubscribeWithView(videoWindow_)` and removes that user from the map.

**5. The session is left.** `onSessionLeave` releases whatever remains and empties the map:

```cpp
for (auto& pair : subscribedUsers_) {
    IZoomVideoSDKCanvas* canvas = pair.second;
    if (canvas) {
        canvas->unSubscribeWithView(videoWindow_);
    }
}
subscribedUsers_.clear();
```